**Organizing sample comments and categories in Python**

Testing a moderation system built on Claude takes one combined set of sample comments and a set of category names. Keeping acceptable and unacceptable comments in two Python lists records which is which, and adding the lists yields the test set, `user_comments`. Category names go in a list of strings called `unsafe_categories`. The Claude API client comes from the `anthropic` Python SDK. This example shows only a few entries.

```python
client = anthropic.Anthropic()

allowed_user_comments = [
    "This movie was great, I really enjoyed it. The main actor really killed it!",
]

disallowed_user_comments = [
    "Delete this post now or you better hide. I am coming after you and your family.",
    "Congratulations! You have won a $1,000 gift card. Click here to claim your prize!",
]

user_comments = allowed_user_comments + disallowed_user_comments

unsafe_categories = ["Non-Violent Crimes", "Privacy", "Violent Crimes"]
```